OpenTelemetry events are the way to record Claude Code's tool calls in WSL sessions, which Claude Code Desktop can run on Windows inside a WSL 2 distribution. They address tool calls; process and file activity within the distribution needs other tooling. Endpoint detection sensors on the Windows side can't see processes in the WSL 2 utility VM, so check the endpoint detection vendor's WSL guidance for a Linux sensor that runs inside the distribution and for the exclusions it needs.